**Sixty seconds have passed and the session hasn't paused**

An administrator of a self-hosted Claude Managed Agents server pauses an agent, waits a minute, and sees the session still marked `pausing`. The code in the sandbox may be compromised: such code can freeze its worker yet keep running and using the sandbox's network access. The remedy is a manual sandbox stop, which is also the right response to any suspicion of compromise. Have an administrator's credential and a terminal ready, set up as they would be for pausing an agent.